**What do I have to switch on to get tool search in the Claude Agent SDK? And does `ENABLE_TOOL_SEARCH=true` force it on every model?**

Nothing needs switching on: tool search, which defers tool definitions and lets the agent discover them on demand, is on by default. The `ENABLE_TOOL_SEARCH` environment variable controls it, and leaving the variable unset behaves the same as setting it to `true`.

`true` is not a force switch, though. In both cases the SDK falls back to loading definitions upfront on models earlier than Claude Opus 4 and Sonnet 4, on Google Cloud Agent Platform models earlier than Opus 4.5, Sonnet 4.5, and Haiku 4.5, and on Microsoft Foundry deployments hosted on Azure. For a model on the SDK's unsupported-model list, no value of `ENABLE_TOOL_SEARCH` overrides the upfront loading.